# How to preflight a Claude API request in Python before swapping models

Changing the model under an existing agent can turn working requests into 400 errors. Three flags in the Models API `capabilities` object predict some of them. This Python function takes one model's `capabilities` as a dictionary:

```python
def preflight(capabilities, thinking_type, uses_async):
    problems = []
    if thinking_type in ("disabled", "between_tools"):
        if not capabilities["thinking"]["types"][thinking_type]["supported"]:
            problems.append(f"thinking type {thinking_type} is rejected")
    if uses_async and not capabilities["async_tools"]["supported"]:
        problems.append("async tools are rejected")
    return problems
```

**Step 1: pass the thinking type.** `thinking: {type: "disabled"}` turns thinking off, and `thinking: {type: "between_tools"}` turns off up-front thinking. When the matching `supported` value is `false`, the model rejects that setting with a 400 error. For `"disabled"`, the value is also `true` on models that don't support thinking.

**Step 2: set `uses_async`.** Async tools let your code reply to a slow tool call immediately and send the result afterward. Pass `True` if the request includes the `wait_20261101` tool or a `tool_result` block with `status: "running"`. Either one triggers a 400 error when `async_tools.supported` is `false`.

**Step 3: keep handling errors.** An empty list doesn't guarantee success, because the API can reject a request for reasons that these flags don't capture:

- The model may not allow the chosen effort level with thinking off.
- The model may not allow the chosen effort level with `"between_tools"`.
- An async request may involve a call that can't be async.
- An async request may come from an organization with HIPAA readiness enabled.